Dmitri maintains an Android app for a language school. His draft code makes the screen wait until the meeting library reports back, and he has assumed that those reports arrive in step with his own calls. Before shipping, he wants to check that assumption.

The Android Join/Start Pattern, an example in the Meeting SDK skill of the partner-built Zoom plugin in Anthropic's knowledge-work-plugins repository, has a guardrail on this: "Treat SDK callback thread behavior as asynchronous; avoid UI blocking."

A callback is code that the SDK invokes to report a result or a change. The pattern's attendee flow uses two kinds: the init callback, whose success the app verifies after initializing the SDK, and the meeting status callbacks, which the app subscribes to before the join call returns. Dmitri rewrites his code to handle these Zoom Meeting SDK callbacks as asynchronous events and removes the wait that blocked the user interface.